**An early adopter wonders whether the usual steps apply**

Back when private connections to Claude were first offered for trial, a ski resort's developer set one up for the lift-maintenance system. She now wants to deploy a config edit and can't remember which generation of setup she has.

The page for her MCP tunnel in claude.ai answers the question. A research preview tunnel shows at least one of three signs:

- a **Beta** badge
- a **Beta token**
- no **Connect tokens** section

If her tunnel's page matches any of these, she shouldn't go straight to the Claude Enterprise steps for deploying a change with Helm, Argo CD, `kubectl apply` or Docker Compose. The guidance titled "Upgrading from research preview" is what she reads first. A missing **Connect tokens** section counts as a sign even when the word Beta appears nowhere on the page.